When a law school clinic practices in an area other than Immigration, Housing, Family or Consumer, Claude is instructed to have the supervising attorney describe the client intake from scratch. Family and consumer clinics get a prepared list to edit. The consumer list runs through debt type, contacts, documentation, filings and deadlines, and the family list runs through relationship, issue, children, safety, orders and hearings. This behavior is set out in the intake step of `build-guide`, a skill of the legal-clinic plugin in the anthropics/claude-for-legal repository.